**Denying some shell commands while keeping Bash (Python Agent SDK)**

To let an agent keep the Bash tool yet refuse its `rm` commands, the Python Agent SDK offers scoped rules. The rule `"Bash(rm *)"` denies calls that match it, judged on the command as written, and no permission mode lifts the denial, not even `bypassPermissions`. Dropping the parentheses and writing plain `"Bash"` does something stronger: the tool disappears from Claude's context. Both forms belong in `disallowed_tools`, a list of strings on `ClaudeAgentOptions` that starts empty.

```python
from claude_agent_sdk import ClaudeAgentOptions

options = ClaudeAgentOptions(disallowed_tools=["Bash(rm *)"])
```